**Fixing Claude Tag's "can't verify whether it includes guests" reply**

Claude Tag's reply "This channel is shared across multiple workspaces, and Claude can't verify whether it includes guests, so Claude can't respond here" has a simple resolution: use a Slack channel that belongs to a single workspace. Check the exact wording first. If the reply instead says the channel is shared with a workspace Claude hasn't been added to, the fix is different, and a Slack org admin should add the Claude app to that workspace.